`temperature`, `top_p`, and `top_k` are sampling parameters that should be left out of Messages API requests to Claude Haiku 5.5. Removing all three is a step in migrating from any earlier Haiku model, including Claude Haiku 4.5. Prompting takes over their role as the way to guide how Claude Haiku 5.5 behaves.